**Our chat UI closes the stream early to show a notice as soon as `stop_reason: "refusal"` appears. Does the Claude SDK thread helper count that as a dropped stream and keep the partial text?**

No. Once the stream has shown `stop_reason: "refusal"`, stopping early gives the same result as reading to the end: the helper for message threads (beta) treats the turn as a refusal. It doesn't keep that turn, it takes back the messages you gave to the call, and its next turn starts a new thread with a create request built on the conversation from before the refused turn. An ordinary dropped stream is handled differently, because there the helper keeps the finished blocks and any text that arrived. After the refusal, send a rephrased message.